For investment decisions, the recommended normalization is the more conservative one: only clearly non-recurring items, no speculative adjustments, and closer scrutiny of "one-time" charges that keep recurring. That is the Base Case, described as defensible to an investment committee. To understand management's view, an analyst uses the Management Case instead, which takes every adjustment management proposes, adopts the company's own meaning of "non-recurring" and yields more aggressive EBITDA adjustments. Both cases are defined in datapack-builder, a skill in the investment-banking plugin of Anthropic's financial-services GitHub repository.